# Troubleshooting: a Delete External Key request on the Claude API fails

**Symptom.** A call to `DELETE /v1/organizations/external_keys/{external_key_id}`, the Claude API endpoint that deletes an external key config, comes back with an error instead of a confirmation.

**Where to look first.** Open the response body and find `error.details.error_code`. The error codes that are specific to this endpoint are reported as the value of that field. Keep in mind that Delete External Key, like any method of the Claude API, can also return the general HTTP errors, so a failure is not always one of the two codes below.

**HTTP 400 with `external_key_in_workspace_policy`.** The organization's Workspace Policy lists this External Key as an allowed key. For as long as that listing stands, the key can be neither deleted nor reconfigured. The deletion can go through only once the policy no longer names the key as allowed.

**HTTP 403 with `sandbox_egress_restricted`.** This is the second code that the endpoint can place in `error.details.error_code`. The status separates it from the policy error: the policy error uses 400, and this one uses 403.

**A workspace still points at the config.** Delete External Key also rejects the request whenever a workspace references the config being deleted. Check for this along with the Workspace Policy: every workspace must have stopped referencing the config before the deletion is accepted.